Kofi's library-catalog Model Context Protocol (MCP) server worked on his laptop, but at its public address every token is refused. The configuration still says `http://localhost:3000/mcp`.

When an OAuth-protected MCP server is deployed beyond localhost, the server URL must be changed to the exact `https` URL that clients connect to. The value does two jobs. It is the `resource` in the Protected Resource Metadata (PRM) document, which clients fetch to discover the authorization server. It is also the expected audience, compared with the token's `aud`.

Kofi's server is written in TypeScript, which adds a detail to watch. `new URL()` adds a trailing slash to a URL that has no path, so `https://mcp.example.com` becomes `https://mcp.example.com/`. If he serves MCP at such a URL, the token's `aud` has to include that slash.